Roof inspectors dictate notes after drone flights, and Claude condenses them into reports. The Python script that tests this feature writes a row for every case, leaving a blank wherever a measurement did not come back. Gaps surface only when someone reads the file days later.

The script is the runner of an eval, and the `/claude-api build-eval` workflow has runners fail loud. When a case succeeded but a required field is missing, the runner raises an error and does not write that row:

```python
def record_success(row, rows):
    for field in ("usage", "cost_usd", "latency_s"):
        if row.get(field) is None:
            raise ValueError(f"missing {field}")
    rows.append(row)
```

A missing field on a successful case points to a runner bug, such as a mismatched field name. Raising exposes the bug, while a default value would hide it behind something resembling a measurement.